# Claude Code Retention Periods Compared

How long Anthropic holds Claude Code data depends on account type, on a privacy setting, and on whether a transcript was deliberately shared.

| Situation | Retention |
| - | - |
| Free, Pro, Max, or Ultra, data use for model improvement allowed | 5 years |
| Free, Pro, Max, or Ultra, data use not allowed | 30 days |
| Team, Enterprise, or API, standard | 30 days |
| Transcript shared with `/feedback`, `/bug`, or `/share` | 5 years |

For consumer plans, a single preference has two effects. With the model improvement setting on, Anthropic trains new Claude models on data from the account, Claude Code use included, and keeps that data for 5 years to support model development and safety improvements. With it off, retention is 30 days. The preference can be switched at any time at claude.ai/settings/data-privacy-controls.

Commercial accounts start from 30 days. Zero data retention (ZDR) is a further option for Claude Code on Claude for Enterprise, open to qualified accounts. Buying the standard Enterprise plan does not include it. The account team confirms eligibility and then enables ZDR for one organization at a time.

The last row concerns reports a person chooses to send. `/feedback` passes comments about Claude Code to Anthropic, which may use them to improve its products and services. `/bug` and `/share` use the same reporting path, so transcripts shared through any of the three commands are kept for 5 years.